A museum's archive team runs long cataloguing jobs with Claude and cannot let any single job spend much beyond $10. Their developer first reached for `task_budget` on the Messages API, but that is a different tool: it is advisory, counted in tokens, and the model uses it to pace itself within one agentic loop.

The fit is a Claude Managed Agents session budget, a hard, dollar-denominated cap on one session that the platform enforces. It must be set at session creation. In the Python SDK's beta namespace:

```python
session = client.beta.sessions.create(
    agent=AGENT_ID,
    environment_id=ENVIRONMENT_ID,
    budget={
        "type": "limit",
        "max_list_cost": {"amount": "1000", "currency": "USD"},
    },
)
```

The amount is in cents, so `"1000"` is $10.00, priced at public list rates. At the cap the session goes `idle` with `stop_reason: budget_reached`. The request that crosses the cap still completes, so the total can finish slightly above it.